# Questions and answers: typing and prompts in a Claude Code terminal session

**How do I put an emoji in the prompt?**
Claude Code 2.1.217 added autocomplete for emoji shortcodes, which are emoji names written between colons. The complete shortcode `:heart:` inserts ❤️ into the prompt input, while the fragment `:hea` displays suggestions.

**Can that autocomplete be switched off?**
Yes. The `emojiCompletionEnabled` setting disables it.

**Does a screen reader tell me what I deleted?**
In `--ax-screen-reader` mode it does, for word and line deletions. Version 2.1.218 added announcements of the deleted text for five shortcuts: `Option+Delete`, `Ctrl+W`, `Cmd+Backspace`, `Ctrl+U` and `Ctrl+K`.

**Why did some permission dialogs stop appearing in auto mode?**
Release 2.1.218 handed three checks to the auto-mode classifier, which decides on permissions in that mode. They are the dangerous-rm, background-`&` and suspicious-Windows-path checks, and none of them opens a permission dialog any longer.

**What about plan mode combined with auto?**
It changed in 2.1.218 too. When the static analyzer cannot prove that a Bash command is read-only, Claude Code no longer prompts, and the auto-mode classifier judges the command.

**A sandboxed command was refused a host and I was never asked. Why?**
One setting produces that result. `sandbox.network.strictAllowlist`, added in 2.1.219, denies hosts that are not on the allowlist for sandboxed commands, and it does so without prompting.